A financial-modeling tool lets analysts ask Claude open-ended questions, and its maker holds the bucket for customers' safety data. A new client asks to be switched on, and the developer wonders who decides whether the client qualifies.

This is the eligibility step of Enterprise Frontier Safeguards (EFS), in beta for customer traffic on Claude Platform. The work is split in two. The tool's maker checks the client's eligibility on its own systems, then marks the client's user profile as eligible. A user profile is an API record that lets Anthropic distinguish one customer's or application's requests from others.

The mark alone doesn't settle the matter: Anthropic then approves or declines it. This sequence applies wherever customers must be eligible, unless Anthropic has told the company that its customers apply directly.